A research-assistant startup keeps a spreadsheet of every Claude model and effort pairing and plans to fill in each box with a paid eval run. The bill for the experiment is climbing.

The model × effort cost walk skips boxes that cannot win. Once a pairing passes the quality floor, it becomes the incumbent, and only pairings projected to cost less get run. Project each cost from the tier's token prices times a measured token profile matched to the candidate's effort.

In a replay of a measured frontier-hard migration, the walk pruned the mid tier's high-effort cell without running it. The actual program had paid real money to learn that this cell was priced above the incumbent. Pruning is a deferral: if the startup's projections recalibrate and a skipped pairing now looks cheaper, it comes back in.